Why a customer-managed key (CMEK) is unusable decides how retries work on Claude Platform. The CMEK is the encryption key you hold in your key management service. If that service is unreachable, Messages API requests fail with a 503 coded `cmek_key_unreachable` and can be retried, and the Message Batches API retries until the key is available or the batch expires. If the key was revoked or disabled, requests that failed during that time aren't retried.